Licensing for Claude for Foundation Models is Apache 2.0. The package is written for Swift, is in beta, and makes Claude available as a server-side language model in Apple's Foundation Models framework. Its source code is hosted on GitHub at https://github.com/anthropics/ClaudeForFoundationModels. The Apache 2.0 license applies to the package, while the Claude usage that an app generates with it is billed to the developer's Anthropic account at standard API pricing.